**Code review: a shell script that reports on a Claude Enterprise Connector Request**

The script below calls the Get Connector Request endpoint of the Claude API's Connectors API, a beta for Claude Enterprise organizations, and prints a few values with `jq`.

```bash
curl -s https://api.anthropic.com/v1/organizations/connector_requests/$DIRECTORY_CONNECTOR_ID \
    -H 'anthropic-version: 2026-10-21' \
    -H 'anthropic-beta: ce-connectors-2026-09-16' \
    -H "Authorization: Bearer $ANTHROPIC_API_KEY" > out.json
jq -r '.id, .name, .email_address' out.json
```

**Comment 1: `.id` is the wrong key.** A Connector Request merges the requests of an organization's current members for one directory connector into a single `BetaConnectorRequest`, and that object carries no ID of its own. It is addressed by `directory_connector.id`, so read that path.

**Comment 2: the other values are nested.** In the endpoint's sample response, the connector's `name` sits inside `directory_connector`, beside `id`, `description`, `directory_url`, `url` and `type` (`"directory_connector"`). The `email_address` belongs to `resolved_by`, which also holds `name`, `user_id` and `type` (`"user_actor"`). The corrected filter is:

```bash
jq -r '.directory_connector.id, .directory_connector.name, .resolved_by.email_address' out.json
```

**Comment 3: a 404 needs handling.** The script assumes that every call succeeds. When no current member has asked for the connector, the endpoint returns `404`, so check the status code before parsing the body as a Connector Request.

**Comment 4: log the error code.** Besides the general HTTP errors, the endpoint can respond with status 400 and the code `too_many_connector_requests`. That value is found in the body:

```bash
jq -r '.error.details.error_code' out.json
```